**Code review question. The PR that moves us from Claude Opus 4.1 to Claude Opus 5.6 leaves our beta headers untouched. Should I approve it?**

Ask for a header cleanup first. Some beta headers aren't needed by Claude Opus 5.6, and removing those is a migration step for Messages API code that starts on Claude Opus 4.7, Claude Opus 4.6, Claude Opus 4.5 or Claude Opus 4.1. Have the author go through each header the client sends and drop the ones the new model doesn't need. The step covers unneeded headers only, so it isn't an instruction to delete all of them. Claude Opus 4.8, Claude Opus 5, Claude Opus 5.5 and the Sonnet starting models don't have this item.